`serde_json::to_value()` gives access to response fields for which the Anthropic Rust SDK (in beta) has no type. Add the crate with `cargo add serde_json`, convert the Claude API response to JSON, and index the result by field name. If the response has no field with that name, the lookup yields null. In this example, `new_field` stands for the field that you want.

```rust
let message = client.messages().create(params).await?;
let fields = serde_json::to_value(&message)?;
println!("{}", fields["new_field"]);
```